**Worked example: following the charges through a long turn**

A developer uses Resumable Messages (Claude API beta, header `resumption-2026-10-08`) with `claude-opus-5-5` to write a long report. The prompt has a cache breakpoint, a marker up to which prompt caching applies, and uses the 5-minute cache.

*First request.* The prompt's complete blocks up to the breakpoint are written to the cache. The model generates text for a long time, and the turn pauses partway through a block.

*Second request.* The developer resumes. The 5-minute cache has expired during the long response, so the prompt is written to the cache a second time instead of being read. The earlier output is now part of what the model sees, so the prompt is longer than before.

*Third request.* After another pause, more output has accumulated. Even with an unexpired cache, this growth can put the last cache write outside the lookback window, the range in which caching finds an earlier write, and a further write follows. A growing prompt can also trigger long context pricing on some models, so the developer checks the pricing of the model in use.

*A variation.* Suppose the third request is refused after the API has started replaying the incomplete block. The developer still pays for that request's input and any new output, at the rates for a refusal partway through the response, regardless of the refusal category.

Throughout the turn, text already counted in `output_tokens` is not counted there again.